`page` is an optional string query parameter of List RBAC Group Members, a beta Claude API endpoint available to Claude Enterprise organizations only. Its value is the `next_page` token taken from the previous response, and setting it fetches the next page of members. For a response whose `next_page` was `eyJjdXJzb3IiOiAicmJhY19ncm91cF8wMSJ9`, the follow-up request is:

```
GET /v1/organizations/rbac_groups/{rbac_group_id}/members?page=eyJjdXJzb3IiOiAicmJhY19ncm91cF8wMSJ9
```